**I believed the tool list had to be frozen for the whole conversation on Claude Opus 5.5, or the reasoning is lost. Our plugins connect halfway through a session. Are we stuck?**

Not necessarily. You're right that preserved thinking records the set of `tools` in each `thinking` block's `signature`, so a tool list that grows when a plugin connects counts as an edit on Claude Opus 5.5. The Claude API beta `inline-tools-2026-09-15` provides an append-only form, one that leaves what was already sent unchanged, for three cases: tools learned mid-session (yours), changes to a tool that keeps the same name, and connectors that re-list their tools. Since it's a beta, check the platform pages for availability before designing around it, and measure the result.